**Q: How do path patterns target other repositories in a Claude Approvals organization policy? I wrote `"src/**"` and nothing matched elsewhere.**

A pattern without a prefix, like `"src/**"`, matches the `src` folder of the config repository alone. An organization policy is the `.claude/approvals.yml` in your `claude-config` repository, and to reach other repositories each `paths` pattern starts with `org:` plus a repository name or wildcard. A leading `!` excludes files from the rule.

| Pattern | Matches |
| :- | :- |
| `"org:**"` | Every file of every repository |
| `"org:web-*/src/**"` | The top-level `src` folder of repositories whose names start with `web-` |
| `"org:**/.claude/**"` | A `.claude` folder at any depth, in every repository |
| `"!org:sandbox/**"` | Excludes the `sandbox` repository from this rule |

The rules apply only where the Claude GitHub App is installed.